**Timeline: one user's Slack credential from April to May**

This timeline follows a single end user through a Java application built on Claude Managed Agents. The calls are in the SDK's beta namespace, and a vault is where Managed Agents keeps MCP server credentials.

**Before 15 April 2026.** The application creates a vault for one person. It is named "Alice", and its metadata entry `external_user_id` = `usr_abc123` records who she is in the application's own user system. Inside it the application creates an OAuth credential named "Alice's Slack", whose access token expires at `2026-04-15T00:00:00Z`. The object that `credentials().create` returns is kept as `credential`, because its `id()` is how the credential is addressed later.

**After a token refresh.** The application now holds a new access token, valid until `2026-05-15T00:00:00Z`, and a new refresh token. It updates the existing credential:

```java
client.beta().vaults().credentials().update(credential.id(),
    CredentialUpdateParams.builder()
        .vaultId(vault.id())
        .auth(BetaManagedAgentsMcpOAuthUpdateParams.builder()
            .accessToken("xoxp-new-...")
            .expiresAt(OffsetDateTime.parse("2026-05-15T00:00:00Z"))
            .refresh(BetaManagedAgentsMcpOAuthRefreshUpdateParams.builder()
                .refreshToken("xoxe-1-new-...")
                .build())
            .build())
        .build());
```

**What moved between the two dates.** Three values changed: `accessToken`, `expiresAt` and `refreshToken`. The first two are set directly on `BetaManagedAgentsMcpOAuthUpdateParams`. The refresh token sits one level lower, in its own `BetaManagedAgentsMcpOAuthRefreshUpdateParams`, which goes into `.refresh(...)`. The whole OAuth object then goes into `.auth(...)`.

**What the May request leaves out.** The server URL, token endpoint, client ID, scope and client secret were supplied at creation, and this update does not send them again.